**What goes in `anthropic-beta`**

The value of the `anthropic-beta` HTTP header is the name of a Claude API beta, and sending that name turns the beta feature on for the request. The header can hold more than one name, with commas between them. This line enables a version of the MCP connector (the beta feature that connects the Messages API to remote Model Context Protocol servers) together with a second beta:

```
anthropic-beta: mcp-client-2026-09-15,inline-tools-2026-09-15
```